A Mac administrator at an advertising agency has pushed Intune Company Portal to every MacBook. Claude Desktop on 3P, set to sign in to Microsoft Foundry with `inferenceFoundryAuthFlow` as `broker`, still shows an error and no account picker.

Company Portal alone is not enough for the OS identity broker, the Microsoft Entra sign-in component that it provides on macOS. Each Mac needs all of the following:

- Intune Company Portal installed.
- An Extensible SSO configuration profile of type Redirect, pointed at the Microsoft Enterprise SSO plug-in and deployed through the MDM (mobile device management) system.
- Enrollment in an MDM and registration in Entra ID.

The broker is unavailable without the Extensible SSO profile, so she checks that item first and deploys the profile through her MDM. A Conditional Access policy that requires a compliant device adds a further condition: the Mac must be marked compliant in Intune.